**Q: We like the browser research analyst from Anthropic's Chat SDK × Claude Managed Agents quickstart, but our team lives in a different chat app. How much work is moving it?**

In the code, it comes down to swapping a few lines in `src/bot.ts` of `managed-agents/chat-sdk` (anthropics/claude-quickstarts). First set up the app for the target platform by following the adapter docs for Vercel's Chat SDK at chat-sdk.dev/adapters. Then read the porting notes, which are in the quickstart's `skill.md` under the heading "Two held streams, no webhooks". For the thinking behind the design, the notes live in two files, `CLAUDE.md` and `skill.md`.